# Schema, Schedule of Activities and Introduction Compared

`FDA-Clinical-Protocol-Template.md` is the NIH/FDA template for Phase 2 and 3 trials run under an Investigational New Drug (IND) or Investigational Device Exemption (IDE) application. It ships as an asset of the `clinical-trial-protocol` skill in Anthropic's healthcare GitHub repository. Three neighboring parts near the front of the template differ in form, purpose and length.

| Part | Form | What it holds | Suggested length |
|---|---|---|---|
| 1.2 Schema | Diagram | A quick "snapshot" of the study design | Ideally limited to 1 page |
| 1.3 Schedule of Activities (SoA) | Table | Procedures at each study visit and all participant contact | No page figure given |
| 2 Introduction | Text in subsections | Background information and rationale for the trial | Approximately 3-7 pages |

The Schema is the overview. Its diagram needs only the level of detail required to convey the design of the study.

The SoA records the detail by visit. It must capture what is done at each visit and every contact with participants, telephone contacts among them. Tests fall within its scope when they are used for eligibility, for randomization or stratification, or for decisions on discontinuing the study intervention.

The Introduction explains why the trial is being conducted. Writers enter nothing directly beneath the Section 2 heading, because the content belongs under the relevant subheadings. The template asks for a brief overview there and accepts a pointer to the Investigator's Brochure (IB) where more detail is needed.